**Finding all approved skills and plugins in one list**

An Owner of a Claude Team or Enterprise organization who wants to see what has been approved for the library can view it in a single list, alongside the skills and plugins that members made or shared. To hide everything except the organization's own items, choose "Your organization" in the Source filter. This list is found by opening Organization settings > Plugins & skills and selecting "Inventory."